Programmers who prefer to stay in PyCharm, IntelliJ or another JetBrains IDE, or in VS Code, Cursor or another VS Code fork, can use Claude Code there on an individual Pro, Max, or Ultra subscription. They sign in with the Claude account credentials they already use for Claude Code in the terminal. Activity in the editor draws down the plan's shared usage limits, the ones that also count activity in the Claude apps and in terminal sessions of Claude Code.